**How many dropped entries should the tampered request in the probe's self-test produce, and with what reason?**

Exactly one. In its third request, `drop_block_probe.py --self-test` resends the thinking block it minted earlier but changes the first user message. On a model with preserved thinking, such as Claude Fable 5.2, the block's signature no longer matches the messages before it. `input_transformations` should then hold a single `{"type": "thinking_dropped", ...}` entry with:

```text
reason: "prefix_binding_mismatch"
```

On the Claude API you should also see the diagnosis header, which names the shape of the edit as `pattern=first_message_rewritten`. These expectations are for the bare command. Appending `--mode error` makes a 400 the expected result, and no drop at all makes the probe print `NOT WIRED`.